New on an e-commerce infrastructure team, Ingrid edits the arrangement that lets a deployment job reach the Claude API in both a staging and a production workspace. She reads the response and asks whether one token will work in both places.

It will not. The Claude API's beta Update Federation Rule endpoint, called with an `org:admin` OAuth token, returns a `BetaFederationRule` object, with `"type": "federation_rule"`. It is an authorization rule binding an external OIDC identity to Anthropic. The rule evaluates its match conditions and mints an OAuth access token for the resolved target, currently always a service account. That token is scoped to a single workspace where the rule is enabled. When the rule is enabled for more than one workspace, as Ingrid's is, the caller chooses the workspace at exchange time, the moment it trades its identity for a token. Her job therefore selects staging or production in each exchange.